**People brainstorm in our coding tool, things like "maybe this module should be split up?" Won't an autonomous Claude Fable 5.1 just start refactoring?**

The autonomy system prompt block (the one beginning "You are operating autonomously.") has an exception written for that case:

```text
Exception: when the user is describing a problem, asking a question, or thinking out loud rather than requesting a change, the deliverable is your assessment. Report your findings and stop. Don't apply a fix until they ask for one.
```

Musing about splitting a module counts as thinking out loud, so the block directs Claude Fable 5.1 to give its view and end the turn without making the change. The push to proceed without asking applies to requested changes. Once the user actually asks for the split, the model treats it as work to carry out.